`ZoomVideoSDKShareOption` and `ZoomVideoSDKShareCursorData` are share-related structs in the Zoom Video SDK for Windows. The option struct consists of two `bool` fields, `isWithDeviceAudio` and `isOptimizeForSharedVideo`. The cursor struct holds cursor information and includes the `int` fields `x` and `y`. Both definitions appear in the Zoom plugin's Windows API reference in anthropics/knowledge-work-plugins.

```cpp
struct ZoomVideoSDKShareOption {
    bool isWithDeviceAudio;
    bool isOptimizeForSharedVideo;
};

struct ZoomVideoSDKShareCursorData {
    int x;
    int y;
    // Cursor information
};
```